**Q: We've built on Zoom's Video SDK for a while. Am I right that the recommended move on a bad connection is to lead with audio?**

Yes, according to the probe-sdk skill in the partner-built Zoom plugin for Claude, which lives in Anthropic's knowledge-work-plugins repository. Its "Video Session Quality Predictor" scenario says to fall back to an audio-first profile when network quality is poor. That fallback is one part of a wider pattern in which diagnostic results from the Zoom Probe SDK are paired with the user experience of the Video SDK session. The capability checks also decide two other things: the default video quality and the renderer path that the app uses.